**Q: `previewFormat: "markdown"` in the TypeScript Claude Agent SDK: what actually ends up in `preview`?**

ASCII art and fenced code blocks. The option lives at `toolConfig.askUserQuestion.previewFormat` in your query options. With the value `"markdown"`, the choices in Claude's `AskUserQuestion` calls (the multiple-choice clarifying questions delivered to your `canUseTool` callback) can carry a `preview` field with that kind of content.

```typescript
options: {
  toolConfig: {
    askUserQuestion: { previewFormat: "markdown" }
  }
}
```

The other value, `"html"`, produces a styled `<div>` fragment instead. Leaving the setting unset produces no `preview` field at all. Claude skips the preview on options where a visual comparison wouldn't help, such as yes/no confirmations, so handle an `undefined` value.